A founder selling phone cases raised his short-video ad budget and the ad platform reports plenty of results. He wants to see that spending next to his real sales, and to know whether last week was better or worse than the week before.

For TikTok Ads, the growth-pulse skill in Anthropic's Small Business plugin tells Claude to use the native connector, the direct link to the ad account, and its `report_integrated_get` call. The pull covers spend, impressions, clicks, results and cost per result, broken out per campaign. The time window is the last 7 days against the prior 7.

The skill gives its reason for including this data: "so paid spend sits beside the sales it claims to drive." Because growth-pulse also draws revenue from connected tools such as Shopify, Stripe and QuickBooks, the founder can read his TikTok costs in the same report as his sales.